The Order tag of the Zoom Commerce API has four operations in the Zoom plugin's Commerce reference (anthropics/knowledge-work-plugins).

```
POST /commerce/order
POST /commerce/order/preview
GET /commerce/orders
GET /commerce/orders/{orderReferenceId}
```

`createOrder` creates a subscription order for a Zoom partner, and `createOrderPreview` previews delta order metrics and subscriptions in an order. `getAllOrders` gets all orders for a partner, and `getOrderDetails` gets order details by order reference ID. The names match the paths in the order shown.